**Q: I assumed I could have Claude write follow-ups tonight and queue them through BoldTrail to go out to my whole list at 9 a.m. That works, doesn't it?**

It doesn't, for two reasons. The BoldTrail plugin for Claude does not currently support scheduling texts and emails, and bulk messaging is not available. What the plugin can do is send a text or an email to a contact. Those messages are sent immediately, pending your review and approval, so approving a follow-up tonight means that it goes out tonight. A message meant to go at 9 a.m. would have to be reviewed and approved at that time. Sending, like every action in the plugin, is performed as you.